**Questions and answers: participant protections in FDA-Clinical-Protocol-Template.md**

These answers concern the NIH/FDA protocol template used by the clinical-trial-protocol skill in Anthropic's anthropics/healthcare repository. The skill's README describes its protocols as preliminary and says they do not constitute official FDA or Institutional Review Board (IRB) determination or approval.

**When must a protocol address consent for future use?**
Section 10.1.4, Future Use of Stored Specimens and Data, applies this instruction when intended or residual specimens are retained after the study is complete. The protocol then includes the consent provisions and the options available for a participant to agree to future use of specimens, images, audio or video recordings.

**Who approves storage of biological samples?**
Under the example text, which writers customize as needed, both the participant and the local IRBs approve. The samples are de-identified and kept at a Biosample Repository, where they could support research into the causes of the condition, its complications and other conditions for which affected individuals are at increased risk, and help improve treatment.

**How are samples tied to participant data without revealing identity?**
The repository receives a code-link. It allows biological specimens to be linked with each participant's phenotypic data while maintaining the blinding of that person's identity.

**Can a participant withdraw consent to specimen storage?**
During the conduct of the study, yes. The example adds a caution: "withdrawal of consent with regard to biosample storage may not be possible after the study is completed."

**Who watches over safety?**
Section 10.1.6, Safety Oversight, says appropriate oversight should be used for each trial. It could include a Safety Monitoring Committee (SMC), Data Safety Monitoring Board (DSMB), Safety Assessment Committee, and/or an Independent Safety Monitor (ISM). The template treats independent oversight as an important component of human subjects' protection and data integrity that should be considered for each study.